**Q: The 1.x Anthropic SDK swapped HTTP libraries, I hear. What are my options for the code I already have?**

There are two. The `anthropic` Python SDK 1.x moved its HTTP layer from `httpx` to the maintained fork `httpx2`, and your project has to choose how to follow.

The first option is to edit imports, so that every object you pass to the SDK or receive from it comes from `httpx2`. That includes custom transports, auth flows and event hooks.

The second is one call at the top of an application entry point:

```python
import httpx2
httpx2.alias_httpx()
```

Leaving things as they are breaks code that exchanges `httpx` objects with the SDK. Whichever route you take, declare `httpx2>=2.0` as a dependency if your code imports it. Code that uses `httpx` for unrelated purposes can stay.